Threads in a Claude Code project (public beta on Pro, Max, Ultra, Team, and Enterprise plans) run as cloud sessions by default. The exception is a thread that you allow Claude to run on your own computer. Its location doesn't change who manages it: Claude still launches it and keeps track of it. For the local case, the project needs a link between claude.ai and a Claude Code session on your machine, and that link is Remote Control.